The Windsor.ai for Social Media plugin for Claude publishes to Instagram in four formats, according to its Claude marketplace listing: Reels, image posts, carousel posts and story posts. Posting happens from Claude and goes through Windsor.ai, as part of the plugin's wider job of publishing and managing organic social media.